`code_execution` is the `name` given to the Claude API's code execution tool, and it is paired with a `type` that holds the dated tool version. In the Anthropic Python SDK, the entry goes in the `tools` argument of `client.messages.create(...)`. The entry doesn't change between a plain calculation, an analysis of an uploaded file and a request that generates a file.

```python
client = anthropic.Anthropic()

response = client.messages.create(
    model="claude-opus-5-6",
    max_tokens=4096,
    messages=[{"role": "user", "content": "Compute the median of [4, 8, 15, 16, 23, 42]"}],
    tools=[{"type": "code_execution_20250825", "name": "code_execution"}],
)
```